"A paragraph can say why one fact matters for the next. A stack of bullets can't." That reasoning sets the format of the drug competitive map in Anthropic's anthropics/life-sciences repository. Analysis of the bottom line, standard of care, competitive dynamics and Level 1 or 2 competitors (minor standard-of-care drugs excepted) goes into list-free paragraphs under headings, where related points are written as connected sentences. Cross-drug comparisons of stage, efficacy, safety, dosing and timing go into tables, with a source link on every figure. These instructions to Claude come from the synthesis phase of the asset-comps skill.